Console Admin API keys can't set a workspace's External Storage or human review. In the Claude Admin API, these are set by sending `inference_data_privacy` to `POST /v1/organizations/workspaces` or `POST /v1/organizations/workspaces/{workspace_id}`. The limit holds even with the Claude Console setting **Allow API keys to perform sensitive actions** on, since this type of key belongs to no user or service account.